**Reading tool input after a move to Claude Opus 5.6**

Tool input is what your code reads from a tool call that the model makes. If your Messages API project starts from Claude Opus 4.5 or Claude Opus 4.1, check how it reads that input as part of migrating to Claude Opus 5.6. Only those two starting models have this step. It isn't listed for Claude Opus 4.6 through Claude Opus 5.5, or for Claude Sonnet 5, 5.5 and 5.6.